**Projects for regular call prep**

A project in Claude Cowork can be created from the working folder, which is the folder on the user's machine that Claude reads deal files from and writes prep sheets to. Creating the project keeps account context, instructions and memory attached. It is the suggested step for anyone who preps sales calls regularly.